**Refactoring walkthrough: from a loop of Claude calls to one PDF batch (Python)**

A script built on the Anthropic Python SDK calls `client.messages.create` once per PDF URL. As the URL list grows, the Message Batches API becomes the fitting tool: it is meant for high-volume PDF processing and takes many documents in one request.

Begin by moving the download and encoding into a function. The returned string is what the `data` field of a base64 document source expects.

```python
import base64
import anthropic
import httpx2

def encode_pdf(pdf_url):
    return base64.standard_b64encode(
        httpx2.get(pdf_url, follow_redirects=True).content
    ).decode("utf-8")
```

Next, take the arguments that went to `messages.create` (`model`, `max_tokens` and `messages`) and nest them under `params`, next to a `custom_id`. Here `pdf_urls` is the script's list of PDF addresses.

```python
client = anthropic.Anthropic()
message_batch = client.messages.batches.create(
    requests=[
        {
            "custom_id": f"pdf-{i}",
            "params": {
                "model": "claude-opus-5-6",
                "max_tokens": 1024,
                "messages": [
                    {
                        "role": "user",
                        "content": [
                            {
                                "type": "document",
                                "source": {
                                    "type": "base64",
                                    "media_type": "application/pdf",
                                    "data": encode_pdf(url),
                                },
                            },
                            {"type": "text", "text": "What are the key findings in this document?"},
                        ],
                    }
                ],
            },
        }
        for i, url in enumerate(pdf_urls)
    ]
)
```

The larger change is in timing. The loop read each reply as its call returned. A batch is processed asynchronously, so the code that consumed replies moves to a later stage that monitors progress and retrieves results after processing finishes.

The model line needs no PDF-related edit. The example uses `claude-opus-5-6`, and PDF support is available on every Claude model. Nor did the original calls depend on a switch, since PDF support is always on in the Messages API, as it is in Managed Agents.